**We manage several clients, and I keep losing track of which accounts and properties belong to whom. Does the Business Context Skills - Automations.app plugin have anything for that?**

Yes. The relevant skill is `business-context-account-mapping`, one of the 12 skills in Business Context Skills - Automations.app, a plugin in the Claude marketplace. Its listing describes the skill's job as building "a safe mapping" across five kinds of things: businesses, client workspaces, source accounts, properties and permitted reporting groups.

For your situation, that means the mapping covers each business and client workspace together with the source accounts and properties involved. It also includes the reporting groups that are permitted, so allowed groupings sit in the same map as the accounts themselves.